**Should I write my own regex to sanitize memory tool paths?**

*Experienced backend dev, Python stack, implementing the handler for Claude's memory tool.*

Use your language's built-in path security utilities. In Python, examples are `pathlib.Path.resolve()` and `relative_to()`. The first produces the canonical path, and the second fails when that path is not under the memory directory:

```python
from pathlib import Path

def is_inside(candidate: Path, memory_dir: Path) -> bool:
    try:
        candidate.resolve().relative_to(memory_dir.resolve())
        return True
    except ValueError:
        return False
```

Run a check like this on every path in every command that Claude sends, since your application performs the file operations. Pattern rejection still has a place beside it: require the `/memories` prefix, refuse `../` and `..\\`, and watch for `%2e%2e%2f`.